Where does a request for more tokens per minute go on Claude Platform on AWS? It does not go to an AWS quota system, since Anthropic handles these rate limits itself. Every organization can raise the matter with Anthropic support or its Anthropic account representative. Organizations without HIPAA readiness, Zero Data Retention (ZDR), or customer-managed encryption keys (CMEK) also have a self-service path: someone with the Claude Console Admin role opens `platform.claude.com/spending/rate-limits` and uses **Request higher limits**.